For work with shadcn/ui components, the Claude marketplace on claude.com lists a plugin built as a Model Context Protocol server, or MCP server for short. That plugin is named Shadcn UI. Someone browsing the marketplace for an MCP server devoted to shadcn/ui components will find it under the plugins path, at https://claude.com/marketplace/plugins/shadcn-ui.